**Discarding a throwaway Managed Agents session completely**

A test session that nobody will read again can be wiped out: record, events, and sandbox, with no way to bring them back. In Claude Managed Agents (beta) that operation is deletion, and it is the wrong choice if the history matters, because only archiving preserves it. Should the agent still be executing (status `running`), send `user.interrupt` by itself and hold off until the session is `idle`. Python code then calls `client.beta.sessions.delete`.

```python
client.beta.sessions.delete(session.id)
```